**Decision Guide: Project or Skill in Claude?**

Projects and Skills both give Claude more context in the Claude apps, but they solve different problems. Projects store knowledge, and Skills perform tasks.

**Choose a project when Claude needs reference material.** A project is a knowledge hub that holds files such as project specs, meeting notes, and research documents. Claude draws on whatever you upload to a project across every conversation within that project.

**Choose a Skill when Claude needs a procedure.** A Skill is a folder containing instructions, scripts, and resources, loaded dynamically when a specialized task calls for it. It encodes how the work should be executed: the specific steps, the order of operations, and the methodology. This makes it the better fit for a repeatable workflow that should run consistently.

| Your need | Feature |
|---|---|
| Research documents available in a set of related chats | Project |
| The same variance analysis method each quarter | Custom Skill |
| Project specs for Claude to consult | Project |
| Meeting notes always structured in one format | Custom Skill |
| Brand guidelines applied to presentations | Custom Skill |

The Skill rows describe custom Skills, which you or your organization create for domain-specific work, as opposed to the built-in Skills that Anthropic maintains.

**If the answer is a Skill,** you do not need to write code or build files by hand. The easiest route is a new chat in which you describe the skill, answer Claude's questions about the workflow, and upload any templates or examples. Then select Save skill on the file that Claude generates. Skills require Code execution and file creation to be enabled.